Which key goes on a request to a self-hosted Claude Managed Agents server? Not the Claude API key used with Anthropic's hosted service. The server has a credential of its own, the server API key, and requests to that server use it instead. If you started the server with the quickstart stack, open the `.env` file and look for the line that begins with `CMA_SERVER__API_KEY=`. The value after the equals sign is what belongs in `ANTHROPIC_API_KEY`.